**Q: What do the investment firms that get the most out of AI actually do differently?**

Anthropic's guide "The AI investment firm" says that most investment firms now use AI, and that the firms getting the most from it organize their work around six best practices. They record baselines. They test agents on the team's work. They write down methods as skills, which are sets of instructions that Claude follows much like an employee would. They redesign roles for human-agent work. They have Claude write the code for calculations that must be exact. And they switch to a new model once it matches the current one on evals, the scored tests that a team builds from its real work.